**Review comments on a runbook for the Claude Security plugin**

A teammate submitted these steps for using the Claude Security plugin in Claude Code on a Git repository:

```text
1. Start Claude Code in src/ and enter /claude-security triage results.sarif
2. Accept the patch offer, apply every patch, open one pull request
3. Enter /claude-security:threat-model, then go straight to step 4
4. Enter /claude-security:attack-surface-analysis and keep coding while it runs
```

**Step 1.** Vulnerability Triage checks a list of findings against the code, and Claude Code must start in the directory that the list's file paths are relative to. That is usually the repository root, so confirm that `src/` is correct. Because step 2 wants patches, add a line saying that nothing may be uncommitted or untracked apart from the list.

**Step 2.** Insert `git status` after the patch job. Patches are drafted in a scratch copy, yet an agent can still edit our own files by accident. Also split the pull request: each patch gets its own, so it can be reviewed and tested alone. Tell readers to open the note `F<n>.md` first, since it gives the exact command, such as:

```bash
git -C "$(git rev-parse --show-toplevel)" apply CLAUDE-SECURITY-<timestamp>/patches/F1.patch
```

The same note is the place to look when `git apply` refuses a patch.

**Step 3.** Once Claude finishes the threat model, `/clear` has to be entered before any further plugin command, so it belongs between steps 3 and 4.

**Step 4.** Remove "keep coding". Until the analysis ends, Claude Code stays open and there are no commits, branch switches, or file edits. Please warn readers that it may take a long time and use a significant number of tokens.